Getting Claude to act inside a browser in August 2025 took three steps under Anthropic's pilot process. A would-be tester first signed up on the waitlist at claude.ai/chrome. Installation came only once access had been granted, with the extension obtained from the Chrome Web Store, and the tester then used their Claude credentials to authenticate. This was the route into the Claude in Chrome research preview announced on August 25, 2025.